**`/security-review` and skills' inline git commands in Claude Code 2.1.323**

`/security-review` was changed in Claude Code 2.1.323 to ask before Claude runs it. The same changelog entry covers the git commands written inline in skills: in bare-repository worktrees and similar folders, they stop until the user allows them. The entry gives the condition "outside auto mode and bypass" for these changes.